**I assumed any of the AWS managed policies for Claude Platform on AWS covers the STS permissions that the gateway needs. Safe assumption?**

Not for all five. The ones documented as already including `sts:GetWebIdentityToken` and `sts:TagGetWebIdentityToken` are `AnthropicFullAccess`, `AnthropicLimitedAccess`, and `AnthropicReadOnlyAccess`; administrator access includes both too. `AnthropicInferenceAccess` and `AnthropicSelfHostedEnvironmentAccess` aren't named in that group, so confirm that a principal using either one holds both actions.

The gateway calls AWS STS as the calling principal to obtain a JWT, which it forwards to Anthropic. That makes both actions mandatory for every principal that calls the API, whether it authenticates with SigV4 or an API key. Lacking either one, requests return a 403 `permission_error` naming the denied action, even with the `aws-external-anthropic` actions allowed. Custom policies must grant the pair.